**Q: Numeric fields in clinical-note-extract: what errors does it guard against, and how?**

Anthropic's clinical-note-extract skill, in the anthropics/healthcare repository, covers these as failure mode 7 in its `failure-modes.md` catalog, named unit/value confusion on numerics. The catalog lists three examples. Raw values get swapped with percent-predicted values. Pre-bronchodilator values get swapped with post-bronchodilator values. Implausible values, such as FEV1 = 470%, are passed through. The skill prevents this with Rule 7, range-check numerics. The catalog also counts this among its silent failures, meaning the output gives no signal that anything went wrong, and it names a range flag as the structural guard.